**Q: Core properties of Agent Skills?**

Anthropic lists four for Agent Skills, the folders of instructions, scripts, and resources that Claude loads when needed:

- **Composable.** Skills stack together. Claude automatically identifies which ones a task needs and coordinates their use.
- **Portable.** The format is the same everywhere, so a skill built once works across Claude apps, Claude Code, and the API.
- **Efficient.** Only what is needed gets loaded, and only when it is needed.
- **Powerful.** A skill can contain executable code, for tasks where traditional programming is more reliable than token generation.